Two ways of signing in sit in front of the lead engineer at a dental-supply distributor as she sets up a weekly reorder agent: her own account, which has administrator rights, or the server API key. She assumes both give the same result.

On self-hosted Claude Managed Agents they differ, because the credential that creates a scheduled deployment (an agent run at set times) fixes what its runs can access.

- **Her personal sign-in:** each run acts as her but gets only the default access of the `user` role. Being an administrator adds nothing.
- **The server API key:** each run has an administrator's access, and the runs carry on even after that key is replaced.

If `user`-level access covers everything the reorder agent touches, her sign-in works. Choosing the key means administrator access that a later key replacement won't cut off.